Page-derived values have to be escaped before a person reads them in an approval question from the browser toolset's `confirm` callable (beta, Anthropic's TypeScript and Python SDKs). In TypeScript, serialize the URL or input as JSON, then replace anything other than a newline or a character in `\x20-\x7e` with a four-digit hex `\u` sequence. Python gets the escaping from one call, `json.dumps(value, ensure_ascii=True, indent=2)`. The TypeScript version is built on `JSON.stringify`:

```typescript
const shown = (value: unknown): string =>
  JSON.stringify(value, null, 2).replace(
    /[^\n\x20-\x7e]/g,
    (match) => `\\u${match.charCodeAt(0).toString(16).padStart(4, "0")}`
  );
```